A truncated zip of a plugin version can end up on disk while the HTTP request looked successful. Comparing byte counts is not an option, because the Claude Enterprise Plugins API leaves the archive's size out of the response, and a `200` status can accompany a partial transfer. Opening the saved archive is the check to perform. It applies to every call to the version download endpoint, `GET /v1/organizations/plugins/{plugin_id}/versions/{version}/content`.